# True or false? Five claims about Claude Managed Agents on Amazon Bedrock

**"Anthropic sends the bill when I use Claude Managed Agents through Amazon Bedrock."**
False. AWS both operates and bills the service on Amazon Bedrock, where it is offered in beta. Requests are addressed to Amazon Bedrock and signed with the developer's AWS credentials.

**"The bearer token that I use for Claude in Amazon Bedrock (`bedrock-mantle`) will also authenticate my agent requests."**
False. Those bearer tokens don't work with Claude Managed Agents. The SDK also uses a different client for Claude Managed Agents than for `bedrock-mantle`.

**"I can't reuse my `bedrock-mantle` model ID for an agent."**
True. The model IDs for Claude in Amazon Bedrock don't work here. An agent's `model` must be the inference profile ID of a Claude model, for example `us.anthropic.claude-sonnet-5-5` in a US region. In the C# and Go SDKs the field is capitalized as `Model`.

**"The `us.` at the front of that ID is only a label."**
False. The prefix of an inference profile ID determines where the model runs. `us.`, `eu.` and `global.` are examples of such prefixes.

**"Access to an agent's MCP tools depends on more than one thing."**
True. Amazon Bedrock AgentCore Gateway supplies agents with their MCP tools, AWS's Web Search Tool included. Access is governed by the IAM role that the session runs as and by the authorization of the gateway itself, so both deserve a look when an agent can't use a tool.